Nayid Orozco is the AI Solutions and Delivery Manager at Prosper Global, a global humanitarian organization, and works in its Technology for Development group. Orozco is responsible for the organization's Claude deployment. The role includes administering the Enterprise workspace, setting the guidelines that govern what data can be used, and serving as a link between the teams using Claude and Prosper Global's legal and data protection colleagues.